**I can't get into my paid Claude account, maybe I forgot which login I used, and I'm still being billed. Can anyone cancel it for me?**

Yes. For paid Claude subscribers who are having trouble accessing their account, Anthropic's support team can help locate your login information, process a subscription cancellation, and check whether you're eligible for a refund.

There is a condition: to help with any of these, the team needs to validate details about your account and the payment method that was used, so have that information at hand. To make the request while locked out, click the message icon in the lower right corner of the Help Center, start a conversation, and choose "I can't login."